**`request_body_over_limit` in `StopFailure` error details**

`"request_body_over_limit: …"` is the text of `error_details` on `StopFailure` when a conversation's messages alone exceed the API's 32 MB limit in the Claude Agent SDK for TypeScript. Version 0.3.229 set this behavior. The same release changed how such a turn ends: its `terminal_reason` became `"api_error"`, where it had been `"image_error"`.

```
terminal_reason: "api_error"
error_details:   "request_body_over_limit: …"
```